The output template of the `capacity-plan` skill in Anthropic's Operations plugin opens with a Current Utilization table. Each person or role gets capacity, allocated and available hours per week plus a utilization percentage:

```markdown
| Person/Role | Capacity | Allocated | Available | Utilization |
|---|---|---|---|---|
| [Name/Role] | [hrs/wk] | [hrs/wk] | [hrs/wk] | [X]% |
```

The Capacity Summary that follows gives total, allocated and available hours per week and counts the people overallocated above 100%.